A question like "How much of all our pipeline/won did Common Room source" gets a side-by-side monthly trend that Claude must mark as correlation, not attribution. One side is CRM outcomes; the other is activity from `records` grouped by `["month"]`, filtered to the `repMetrics` agreed as sourcing. Those figures are attempts, as sends that failed or are still running are counted too. Lead-source values from the CRM reflect the customer's channel naming and are never presented as credit for Common Room. This is path C in the Common Room plugin's roi-attribution skill, which also offers domain-matched path A on the top play.